# One turn, traced from first event to last

The trace below follows a Python client through a single turn of a Claude Managed Agents session that has async tools turned on (beta, header `managed-agents-2026-04-01`). The agent has a custom tool named `deploy`, on `always_allow`.

1. The client enters `with client.beta.sessions.events.stream(session_id) as stream:`. Nothing has been sent yet, because the stream opens before the first message.
2. The client asks for the deploy, then loops with `for event in stream:` and branches on `event.type`.

```python
client.beta.sessions.events.send(
    session_id,
    events=[{"type": "user.message",
             "content": [{"type": "text", "text": "Deploy main to staging."}]}],
)
```

3. The agent calls the tool, and `agent.custom_tool_use` arrives with `name`, `id` and `input`. The client hands the ID and input to its own `deploy` function on a thread: `threading.Thread(target=deploy, args=(event.id, event.input)).start()`.
4. With the deploy still running, the client sends a second `user.message` of the same shape, this time asking for the release note.
5. If `session.status_idle` arrives with `stop_reason.type` equal to `requires_action`, the client keeps reading. A call is waiting on it, so the turn has not ended.
6. The thread finishes and reports back, where `call_id` is the `id` from step 3:

```python
client.beta.sessions.events.send(
    session_id,
    events=[{
        "type": "user.custom_tool_result",
        "custom_tool_use_id": call_id,
        "content": [{"type": "text", "text": "Deployed to staging."}],
        "is_error": False,
    }],
)
```

7. A `session.status_idle` event with `end_turn` marks the end of the turn, and the client leaves the loop. A different stop reason (other than `requires_action`) or a `session.status_terminated` event would also have stopped this simple client.

The wording and order of the agent's messages differ from run to run, and a quick deploy can finish before the draft is written.